Stop sequences on the Claude API can serve as content-aware early exits. The developer registers a sentinel string as a stop sequence, for example `<CANNOT_REVIEW>`, which the model emits when it cannot proceed with the task. Generation ends at the sentinel, so no output tokens are spent on an explanation of why the task could not be done.